To keep long sessions manageable, the team behind a text adventure game wrote a function that deletes the oldest turns before every Claude API call. Another function rewrites `system` whenever the player enters a new region, and a third reshuffles `tools` by what the player is carrying. A new engineer suspects these helpers are changing earlier turns in ways that matter and wants guided help.

The `/claude-api` skill has a subcommand for code that edits, trims or reorders earlier messages, `system` or `tools` between calls:

```
/claude-api preserved-thinking-migration
```

All three helpers match that description. The engineer can also start from `/claude-api latency-optimize` and say that the code seems to change earlier turns. It reads the loop, says where the changes happen, and offers `preserved-thinking-migration` once. On a yes, it continues with that migration in the same session.